A spreadsheet at a moving company tracks which leftover demo conversations have been cleared from claude.ai. The developer's script ticks the "done" column whenever the removal request comes back with any JSON body at all.

The Compliance API gives a firmer signal. Each successful delete returns a small confirmation envelope with an `id` and a `type` discriminator, a string that names what happened. For Delete chat it looks like this:

```json
{
  "id": "claude_chat_01H5CWunD7RpVJ5bHa8RCkja",
  "type": "claude_chat_deleted"
}
```

The script should check `type` before ticking the column, as in this Python test on the parsed body:

```python
confirmed = body.get("type") == "claude_chat_deleted"
```

For files, project documents and projects, the exact `type` value appears in each delete endpoint's response schema in the API reference and should not be guessed. These deletes are permanent, are limited to Claude Enterprise organizations, and require `delete:compliance_user_data`.